It is late afternoon, and a consumer-protection clinic student has a request for documents ready to mail. Before he seals the envelope, he wants a quick list of what to confirm.

The client-letter skill in the legal-clinic plugin of Anthropic's claude-for-legal repository lists three checks before any of its letters is sent:

1. The draft has been reviewed under the supervision protocol (queue / flag / lighter-touch) set in `~/.claude/plugins/config/claude-for-legal/legal-clinic/CLAUDE.md`.
2. All internal review labels are gone from the client-facing copy. That covers `[AI-ASSISTED DRAFT]` and any `[VERIFY]` or `[FACT NEEDED]` tags.
3. The sign-off conforms to the jurisdiction's student practice rule for law-student-signed correspondence.

The third check matters because the skill's templates use a generic sign-off. Some jurisdictions require specific forms, so he compares his closing lines against his own rule.